An online tutor's custom classroom app refuses to let her in and prints the number 3009. She messages the developer who maintains it: did she forget something, type something wrong, or is the room unreachable?

The app is built on the Zoom Video SDK for Linux. The guide in the partner-built Zoom plugin, in the anthropics/knowledge-work-plugins repository, lists three session error codes:

| Code | Name | Description |
|---|---|---|
| 3001 | Session_Join_Failed | Failed to join |
| 3008 | Session_Need_Password | Password required |
| 3009 | Session_Password_Wrong | Wrong password |

The developer can answer from the table. Code 3009 is Session_Password_Wrong, so the password she entered is incorrect. Code 3008, Session_Need_Password, would have meant that the session requires a password. Code 3001, Session_Join_Failed, reports that joining failed, and the guide's description names no specific cause for it.